**Artifacts (in chat) and BAA coverage**

Artifacts in chat are covered as Eligible Services in Claude Enterprise under versions of Anthropic's Business Associate Agreement (BAA) accepted after 12/2/25, in organizations whose Primary Owner has activated HIPAA compliance. Three other kinds are excluded: published artifact pages, artifacts in Cowork (local mode), and artifacts in Code (local mode). Those three are not covered even if they are accessible in the organization.